**What does "spend" mean on the User profiles page?**

*I clicked one of our linked billing customers in the Claude Console and assumed the spend figure was their bill. My cofounder says it isn't. Who's right?*

Your cofounder is. With linked billing (in beta), where a customer links its Claude Console organization to your platform and Anthropic bills it directly, selecting a customer on the User profiles page shows that customer's usage. The spend shown for you there covers only what your platform paid on the customer's behalf, meaning the requests you sent as platform-paid. Charges billed to the customer aren't part of your spend, and a platform never sees what a customer actually pays.